The roughly 4-minute timeout in programmatic tool calling limits how long a call from Claude's code waits for your tool result before it raises a `TimeoutError`. Programmatic tool calling is the Claude API feature that lets Claude invoke your tools from a code execution container, with `code_execution_20260120` or later. To stay within the limit, implement timeouts for your own tool execution, and consider breaking long operations into smaller chunks.